**I've defined my agent with the Anthropic Terraform provider, and now I can't find the resource for a session. What's it called? I'd like one to start every night.**

There is no such resource, because the Anthropic Terraform provider doesn't model sessions as resources. You can't declare a session in a resource block and have `terraform apply` manage it.

For your nightly case, use a scheduled deployment, which is the way to start sessions on a schedule. If you want your own code to start a session instead, output the agent's `id` and the `environment_id` from the Terraform configuration, and pass them to the SDK's method for creating a session.